A cost accountant notices that reports from the Claude for Manufacturing plugin list each number with its origin in a table. Quotes for make-to-order jobs depend on the plant's rates, so she asks whether those rate values are always printed in that table too.

The table is the figures block, required by the shared file `computed-figures.md` in Anthropic's `claude-plugins-official` repository. That file leaves the handling of rates to another file in the plugin, `secret-config.md`. Rates follow `secret-config.md` whether they are read from an `MFG_*` variable or from the plant profile. The figures block names the source of the rate, and the value appears only where the audience rule allows. The accountant can therefore see in the block whether a rate came from a variable or from the profile, even in an output where the value itself is not shown.